`slack_channel_id` and `claude_tag_category` are two more ways to group Claude Tag spend on the cost endpoint of the Usage and Cost Analytics API, alongside `claude_tag_user_id`, which gives one row per attributed Slack user. Grouping values go in the `group_by[]` parameter of `GET /v1/organizations/analytics/cost`. The endpoint is in beta and is available to organizations on a Claude Enterprise plan.

```
group_by[]=slack_channel_id
```